The list operation for a Claude Tag Bundle's domain entries returns its host allow and block rules, including ones added in claude.ai. Some may be read-only entries, which the API can neither update nor delete. Hosts that credentials allow are absent from the result, so the list alone isn't a complete view of what the Bundle opens to Claude; read the Bundle's credentials as well. The operation belongs to the Claude Tag API, in beta for Claude Enterprise organizations only.